**My integration test for disconnected customers is flaky**

*The test ends a linked billing connection, calls the Claude API with the old access token and asserts a 403. It passes some days and fails on others with a 401. What should I assert?*

Accept either error. A connection is the record that ties a customer's Claude organization to one of your user profiles. After it ends, each request with its token can get a 401 `authentication_error` or a 403 `user_profile_billing_not_authorized`, in no fixed order. A test for this beta feature shouldn't expect one of them first or expect repeated calls to agree. A 401 alone doesn't prove a disconnect in production, since expired and refreshed tokens produce it as well.